Comments on an artifact, a project shared by a colleague, seat updates, invitations to join the organization, and answers to a member's own requests all arrive as product notifications in Claude. An Enterprise Owner hoping to silence some of them needs to ask the support team about it. They can't be stopped with "Email updates from Anthropic," since that switch covers Anthropic's feature, tip, and offer emails and leaves product notifications running.